**Q: Building on the Claude Agent SDK, plus some `-p` scripts. How do I get file checkpoints in both?**

Each has its own switch. In an Agent SDK session, turn on file checkpointing (snapshots of the files Claude edits) with the SDK's `enableFileCheckpointing` option. In a bare `-p` run of Claude Code, set this environment variable:

```
CLAUDE_CODE_ENABLE_SDK_FILE_CHECKPOINTING=true
```

Putting `"fileCheckpointingEnabled": true` in settings.json won't help, because these sessions ignore that key. Check your organization's managed settings too. On Claude Code v2.1.331 or later, a managed `fileCheckpointingEnabled` of `false` keeps checkpointing off in `-p` runs and SDK sessions regardless of the option or the variable.